Two tunnel clients in Claude Enterprise MCP tunnel stacks can both log `relay authenticated` and pass the Verify connection checks, while only one of them uses the network's HTTP forward proxy. The other has no forward proxy address and reaches Anthropic directly. Telling them apart takes a report of the route that each client takes, and the tunnel client's `doctor` command produces that report.